With the AWS KMS key created and its ARN in hand, the Owner at a craft-brewery distributor is ready to apply it to the company's Claude Enterprise organization and needs the exact clicks.

Adding a customer-managed encryption key (CMEK) happens in claude.ai:

1. Open **Data and privacy** under **Organization settings** and find **Encryption keys**.
2. Click **Add key**, enter a **Display name**, and select **AWS KMS**.
3. Tick the checkbox confirming that you have read the CMEK documentation, then click **Continue**.
4. Check that the key policy contains the **Organization ID for the key policy** shown in the dialog box.
5. Paste the ARN into **KMS key ARN** and click **Add**.

This is irreversible. The single key applies to the whole organization, can't be removed or replaced, and turns off or changes some features for every user.